Seeing `public` in the discovery document might suggest that an app could receive a public subject identifier from signing in with Claude. It won't, because this beta feature always gives the app a pairwise `sub`. The document simply lists two subject types, `public` and `pairwise`, and only the latter is delivered to your app. The field where both values appear is `subject_types_supported`.